Skipping the consistency check is correct in one case for the beta Access Transparency transparency log: the signed checkpoint you kept covers no entries. Every log extends the empty log, so you take the latest checkpoint as your new reference without requesting a proof. Add this branch ahead of the call to `GET /v1/compliance/transparency_log/consistency` in the Compliance API, which answers `400` when `from` is less than 1. The branch applies when the held checkpoint has tree size 0.